**Worked example: an administrator's first day with CMEK in the Claude Console**

Priya wants her team's Claude Platform workspace to use a customer-managed encryption key (CMEK) held in AWS KMS. She opens the Data retention page in the Claude Console and finds nothing about keys. At the top of the page is a dropdown menu, and the **Encryption keys** section calls for selecting **Organization** there. She does so, and the section is still absent.

Two explanations remain. Her role might not include the section, or her organization might not have CMEK turned on. Her role turns out to be fine, so she contacts her Anthropic account team, who are the ones to turn CMEK on. Afterward the section appears, and she attaches a key to the workspace.

Later a colleague asks her to point the same workspace at another key. The attempt is refused:

```text
This workspace already has a different external key attached.
```

Once a workspace has a key, that key can't be replaced. Priya creates a new workspace for the second key.

That afternoon a teammate forwards some access-denied entries from CloudTrail and asks whether they came from Anthropic's key checks. Priya compares three fields on each one: `requestParameters.encryptionContext.associatedData` must be `Y21lay12YWxpZGF0aW9u`, `userIdentity.accountId` must be `915198916910`, and `resources.ARN` must be her key's ARN in the form `arn:aws:kms:<REGION>:<AWS_ACCOUNT_ID>:key/<KEY_ID>`. All three match, so the entries are the expected ones and can be filtered out.